Checking case reference numbers, summarising a judgment, collecting arguments on both sides of a thesis, describing where case law stands and assembling material for a pleading are all handled by one skill in the Lawtern plugin for Claude. It covers Polish case law together with rulings of TSUE (the Court of Justice of the EU) and ETPCz (the European Court of Human Rights). The skill is called orzecznictwo, and Lawtern states that its answers do not constitute legal advice.